**I added `cache_control` to an old message halfway through a Claude Sonnet 5.5 chat. That technically edits history, so have I broken the thinking after it?**

You haven't. Claude Sonnet 5.5 is a model with preserved thinking, so the Claude API runs a prefix check on the thinking blocks you send back. A block fails if `system`, `tools`, or an earlier message changed after Claude produced it. A `cache_control` marker isn't treated as such a change, because it only says where to cache and isn't content that Claude reads.

The exemption covers the marker alone. If you also reword the message that carries it, the edit counts, and the thinking that came after that message becomes invalid.